A bike-share support platform wants one admin page with two lists: buckets that its city operators hold, and buckets that the platform holds itself. The operators are easy, since each has a customer ID. The developer can't work out what to look up for "us," and has hard-coded those bucket IDs in a config file.

Claude Platform's Admin API handles this in the same call. `GET /v1/organizations/external_storage` lists External Storage, the Admin API's name for buckets registered for Enterprise Frontier Safeguards (EFS). Its `user_profile_ids[]` filter accepts up to 10 IDs, and an empty entry in that filter matches storage held by the calling organization itself.

The first list comes from filtering on the operators' user profile IDs, and the second from an empty entry. An empty entry that slips into an operator's lookup would add the platform's own storage to that operator's results.